**The Data settings for Claude Data betas**

**Data**, a heading in Organization settings > Artifacts, holds the settings for two Claude Data beta features. Certified queries are the official queries a data team has approved, and live sharing shows colleagues a dashboard's results from the sharer's connections. Owners and Primary Owners on Team and Enterprise plans manage both there, apart from the main Claude Data setting under **Templates**. Both betas are on by default on Team plans and off by default on Enterprise plans.